**Q: I'm writing our on-call runbook for a self-hosted Claude Managed Agents server. If an agent gets paused overnight, can whoever's on call resume it?**

Only if that person is an administrator, at least for two kinds of pause. An agent that risk detection paused, or that an administrator paused, can be resumed by an administrator and nobody else. For anyone without that role, the runbook step is to ask an administrator.

Add one more line to the runbook: if the agent still meets the rule for pausing agents automatically, the next risk detection check can pause it again after it's resumed.